A veterinary supply shop wants Claude to use all the catalog actions that its MCP (Model Context Protocol) server publishes. The first Go draft discards errors with `_`, so nobody would learn why an action went missing. For the Anthropic Go SDK's beta tool runner, which runs the tool use loop automatically, the collecting code iterates over `session.Tools` and checks two separate errors:

```go
var tools []anthropic.BetaTool
for mcpTool, err := range session.Tools(ctx, nil) {
    if err != nil { log.Fatal(err) }
    tool, err := mcp.NewBetaTool(mcpTool, session)
    if err != nil { log.Fatal(err) }
    tools = append(tools, tool)
}
```

The first `err` is yielded by the iterator along with each tool. The second is returned by `mcp.NewBetaTool`, from `github.com/anthropics/anthropic-sdk-go/v2/mcp`, which performs the conversion. Here `session` is the connected MCP session, and it stays open until the runner has finished.